Planning the worst case for a parking-garage help point, a developer wants to know how long a driver could wait before the screen switches from Claude's answer to a canned message. The Guzzle timeout is 4 seconds, so the first estimate was 4 seconds.

That estimate is low. The Claude API PHP SDK retries an attempt that times out, and `'maxRetries'` defaults to 2. Wall-clock time can reach the timeout times (`maxRetries` + 1), plus backoff, meaning the pauses between attempts. Here that is 12 seconds plus backoff. The call then throws `Anthropic\Core\Exceptions\APIConnectionException`, which is what the help point catches to show its canned message. Lowering `'maxRetries'` shortens the wait:

```php
use Anthropic\Client;
use GuzzleHttp\Client as GuzzleClient;

$client = new Client(requestOptions: [
    'transporter' => new GuzzleClient(['timeout' => 4.0]),
    'maxRetries' => 1,  // up to 8 seconds, plus backoff
]);
```